**Telling a `400` from a `404` on a Claude Enterprise plugin lookup**

Two different status codes signal a bad plugin identifier in the Claude Enterprise Plugins API. A `404` comes back when the ID is correctly prefixed but matches nothing in the organization's inventory. A `400` comes back when the ID does not start with `plugin_`, for example when a `pluginver_` version ID is placed in this path by mistake:

```
GET /v1/organizations/plugins/{plugin_id}
```

In either case, the value to inspect is the `plugin_id` path parameter.